**Why a containerized browser counts as remote**

Two things sit in the code that talks to the Claude API: the API key and the conversation. Neither belongs in the container where the browser runs, so that code goes elsewhere. The beta browser toolset of the Python and TypeScript SDKs follows that code, because both the tool runner and `tool_result` (`toolResult` in TypeScript) run the toolset in the calling process. Once the two are separated, the browser's filesystem is not the toolset's filesystem, which makes it a remote browser that must be handled as one.